The Messages API on Amazon Bedrock, a platform listed separately from Amazon Bedrock (bedrock-runtime), takes `output_config.effort` to control Claude's token spending on 11 models. They are Claude Fable 5.1 and 5, Claude Mythos 5.1 and 5, Claude Opus 5.5, 5, 4.8 and 4.7, Claude Sonnet 5.5 and 5, and Claude Haiku 5.5. Managed Agents on Amazon Bedrock lists effort for more models, 17 in all.